# How to set up the recording controller and test permission (Zoom Meeting SDK, Windows)

The partner-built Zoom plugin in Anthropic's `anthropics/knowledge-work-plugins` repository includes a C++ example of local recording, which saves meeting video and audio to the local disk as MP4 files. Two jobs come before any recording: wiring up the controllers and checking permission.

**1. Get the controllers.** `initializeRecording(IMeetingService* meetingService)` asks the meeting service for an `IMeetingRecordingController`. If the pointer is null, it logs an error and returns. It also fetches the `IMeetingParticipantsController`, which permission checks need.

```cpp
g_recordController = meetingService->GetMeetingRecordingController();
if (!g_recordController) {
    std::cerr << "Failed to get recording controller" << std::endl;
    return;
}
g_participantsController = meetingService->GetMeetingParticipantsController();
```

**2. Attach the listener.** Construct a `MeetingRecordingCtrlEventListener`, the example's class for recording events, with a lambda that runs when recording privilege is granted. Register it with `SetEvent` and compare the `SDKError` result with `SDKERR_SUCCESS`.

```cpp
g_recordListener = new MeetingRecordingCtrlEventListener(
    []() { attemptToStartRecording(); }
);
SDKError err = g_recordController->SetEvent(g_recordListener);
if (err != SDKERR_SUCCESS) {
    std::cerr << "Failed to set recording listener: " << err << std::endl;
}
```

**3. Check permission.** The helper `canStartRecording()` first confirms that local recording is supported, then asks whether it can start. In the second call, `false` selects local recording and `0` refers to the current user.

```cpp
if (!g_recordController->IsSupportLocalRecording()) return false;
SDKError err = g_recordController->CanStartRecording(false, 0);
```

**4. Act on the result.** `SDKERR_SUCCESS` makes the helper return true. `SDKERR_NO_PERMISSION` makes it call `g_recordController->RequestLocalRecordingPrivilege()`, which asks the host, and then return false. Every other code is logged as "Cannot start recording" and also returns false.